**How to order a cost reduction pass on a Claude API project**

Work through the levers in a fixed sequence, since the order protects output quality.

1. **Start with the free wins.** These are the changes that reduce the bill while leaving output quality intact. There are five: prompt caching, input-token hygiene (which includes an audit of your prompts), loop hygiene, output-token hygiene and batch processing.

2. **Leave prompt caching on.** Caching is a permanent fixture of the integration. It stays enabled after the cost exercise ends and while you experiment with everything else.

3. **Turn to the tradeoffs last.** Budgets, effort, model choice and multi-model architectures all exchange cost for intelligence. Each one alters what the model is able to do, and pushing one too far loses quality that the free wins never put at risk. That asymmetry is the reason they wait until the end.

4. **Hillclimb once you have an eval.** An eval is a check of your application's outputs against a quality bar. When the project has one, apply levers as a hillclimb: make a single change, run it against the eval, and then either keep the change or revert it before trying the next.

A team following this sequence might enable caching, tidy its agent loop and move suitable work to batch processing before touching effort. It would then lower effort as one isolated change, read the eval result, and restore the earlier setting if quality dropped.